A team lead messages Omar, the Claude Tag admin at a game studio: the #build-pipeline channel needs the same access for Claude that another team already has. Omar is thinking about this one channel, so he wants to start from it.

Claude Tag lets him attach a bundle, a set of access for Claude, from the destination's side. In the admin settings at `claude.ai/admin-settings/claude-tag`, he goes to the **Channels** tab and opens the page for #build-pipeline. Under **Claude's access** he selects **Add**, chooses **Bundle**, and picks the bundle from there. A workspace's page works the same way if he wants the bundle across all of that workspace's channels.

If #build-pipeline is public, anyone who joins it gains the bundle's access, so elevated credentials belong in private channels. Omar tests in a new top-level thread, since running threads don't fully pick up the change.